**Describing individual tool fields without switching to JSON Schema**

*My tool in the Python Agent SDK takes a `latitude` float, and I'd like a short explanation attached to that one field. I figured only JSON Schema could do it. Am I stuck rewriting my schema?*

You can keep what you have. In the simple type mapping and TypedDict forms of the `input_schema` passed to the `tool()` decorator, wrapping a type in `Annotated[type, "description"]` sets that field's description. Both forms look like this:

```python
from typing import Annotated, TypedDict

# Simple type mapping
schema = {"latitude": Annotated[float, "Latitude coordinate"]}


# TypedDict class
class ForecastArgs(TypedDict):
    latitude: Annotated[float, "Latitude coordinate"]
```

In each case the field's type is `float`, and the string "Latitude coordinate" becomes its description.